**`chatTabEnabled`, `coworkTabEnabled`, `isClaudeCodeForDesktopEnabled` and `desktopHome`**

These four keys belong to the Capabilities category of the managed configuration for Claude Desktop on 3P (third-party). `chatTabEnabled` appears in the app as Allow Chat, `isClaudeCodeForDesktopEnabled` as Allow Code and `desktopHome` as Desktop home. `coworkTabEnabled` has a label that differs from its key name: the app calls it "Allow tasks". All four carry the Admin Console badge, so they also work with Admin Console deployments.